**Starting with one host and adding availability later**

Availability for a Claude Platform MCP tunnel can come from repeating an identical configuration on multiple hosts, while a basic install needs just a single machine running hardened containers. Both layouts use the Docker Compose deployment of the tunnel stack. Hardened defaults do not transfer responsibility: the operator must still fit this reference setup to their own organization's security requirements. MCP tunnels on Claude Platform remain in research preview.